`workflows/*.js` files are dynamic workflow scripts in Claude Code, used to orchestrate many subagents from a script. Claude writes the scripts, and they are saved from `/workflows`. Once saved, each workflow runs as a `/<name>` command. The files can exist at project scope, in the repository's `.claude/workflows/`, or at global scope, in `~/.claude/workflows/`, where they are available across all your projects on the machine.